**Post-incident review: a Claude Managed Agents turn left waiting on an unanswered tool call**

*What happened.* A Python script streamed events from a Managed Agents session, printed some text and exited cleanly. The requested refactor was unfinished.

*Cause.* The agent's toolset used the `auto` permission policy. One call reached no determination, so its `agent.tool_use` event arrived with `evaluated_permission` equal to `"ask"`, meaning the call was paused for the client's decision. The same pause occurs under an `always_ask` policy, and `agent.mcp_tool_use` events signal it the same way. The script had no branch for this case. It also broke out of its loop on every `session.status_idle` event, including one whose `stop_reason.type` was `requires_action`, which means the session is waiting on the client.

*Fix 1: answer the pause.* `approve` is our own function, and it returns false on runs that nobody is watching.

```python
if (event.type == "agent.tool_use" or event.type == "agent.mcp_tool_use") and event.evaluated_permission == "ask":
    client.beta.sessions.events.send(
        session_id=session.id,
        events=[{
            "type": "user.tool_confirmation",
            "tool_use_id": event.id,
            "result": "allow" if approve(event) else "deny",
        }],
    )
```

*Fix 2: inspect the stop reason.*

```python
elif event.type == "session.status_idle":
    if event.stop_reason.type != "requires_action":
        break
elif event.type == "session.status_terminated":
    break
```

*Fix 3: distrust a quiet close.* The review found that the script also treated the end of the SSE stream as success. A stream can fail, and it can end with no error while the turn is still in progress. The script now reconnects until it has read one of the two statuses that trigger a `break` above.

*Follow-up.* The agent will gain a custom tool. On `agent.custom_tool_use` events, `evaluated_permission` determines whether our client runs the tool, so the new handler has to read that field first.